The Code Modernization plugin in the Claude marketplace gives the user four things after the `/modernize` command is run on a legacy codebase: an assessment, an interactive map, the business rules mined from the code, and a plan. The plan is something that the user approves. The upgrade, rewrite or rebuild of the legacy code comes after these four items.